**Finding Claude's monthly recap on the web**

A retired teacher uses Claude in a browser to plan lessons for the adults he tutors. A friend mentioned a page that sums up each month of use, and he has clicked through his chats without finding it.

What he is after is the monthly recap, Claude's view of how a user works with it each month. On the web, in the new Settings layout, it sits under Settings > Wellbeing > Reflect. He opens Settings, chooses Wellbeing, and then chooses Reflect.

That path applies to the new Settings layout on the web. To see a recap, he also needs a Free, Pro, Max, or Ultra plan with memory turned on. When Anthropic announced general availability in the Claude changelog, it said the recap was rolling out and might not be on every account yet.